**Q: Getting a validation error when I return a zoom image to `computer_toolset_20260801`. Do size limits apply to those too?**

They do. The computer use toolset rejects any screenshot or zoom image that is over the model's image limits; it doesn't shrink the image for you. Every model that supports this toolset accepts up to 2,576 pixels on the long edge and 4,784 visual tokens in total, counted as `⌈width / 28⌉ × ⌈height / 28⌉` (approximately 3.75 megapixels).

Resize in your application before the image goes into the `tool_result`. Keep the scale factor that you used for screenshots, because Claude's coordinates are in the pixel space of the full-display screenshots it receives, and you need to map them back to the real screen.